A team lead is splitting a training day into blocks and needs to know which blocks involve writing code, and in which files. Anthropic's Research Desk workshop for Claude Managed Agents (anthropics/cwc-workshops) has six acts, and its numbered TODO stubs, the parts left for participants to write, fall in four of them:

1. Say hello: TODOs 1 and 2.
2. Staff the desk: TODOs 3 and 4, both in `src/lib/provision.ts`.
3. One company, done properly: TODO 5 in `src/lib/analysis.ts` and TODO 6 in `src/lib/sessions.ts`.
4. The desk's training manual: no TODO; participants edit the skill and publish a version.
5. Talk to the head of research: TODO 7 in `src/lib/orchestrator.ts`.
6. The standing desk: no TODO.

Each act begins with its stubs and then runs, so Acts 4 and 6 are the two blocks without a stub to fill.